# Questions and Answers: The `sources` Schema for a Claude Tag Slack Channel

These questions concern `anthropic_beta_claude_tag_slack_channel`, a data source in the Anthropic Terraform provider that reads a Slack channel set up for Claude Tag. Its read-only `sources` attribute names, for each setting, the settings level that the value in `settings` comes from.

**Do `sources.model` and `sources.reply_mode` have different shapes?**
No. The two share an identical nested schema.

**Is that shape shared with other settings?**
Yes. `sources.guest_policy` and `sources.instructions` follow the same nested schema, so all four list the same levels with the same attributes inside them.

**What is inside `default` and `slack_default`?**
The schema lists nothing inside either one, under `sources.model` or under `sources.reply_mode`. They are the only two of the six levels without attributes of their own.

**Which levels carry an identifier?**
The other four do: `slack_channel`, `slack_grid_channel`, `slack_parent_channel` and `slack_workspace`.

**How is a parent channel identified?**
Both `sources.model.slack_parent_channel` and `sources.reply_mode.slack_parent_channel` hold a read-only string called `slack_channel_id`. The name does not mention the parent, but at this level the value is the parent channel's identifier. It starts with `slch_`, the same prefix as the data source's own `id`.

**Can a configuration set any of these attributes?**
No. The levels under `sources.model` and `sources.reply_mode`, along with the identifiers they hold, are all read-only.